A volunteer coordinator at a small food pantry has been asked to start applying for funding, and she keeps answering the same questions about her organization each time a new opportunity appears. She wonders whether those answers could live in one place.

That is how the grant-rfp-writer skill works. It is part of Anthropic's Small Business plugin, kept in the anthropics/knowledge-work-plugins GitHub repository, and it relies on an organization profile that is "built once, read by every later step." The profile holds identity and registration details, classification codes, capacity, programs, people and past submissions.

The skill's reference file, `org_profile.md`, gives the reason for building it first. Without the profile, every search for opportunities is guesswork, and every go/no-go decision, meaning the choice of whether to pursue an opportunity, is slow.